The portfolio-rebalance-review skill, part of Anthropic's Claude for Financial Advisors plugin, tells Claude to flag any proposed sale at a loss paired with a buy of a fund tracking the same or a substantially similar index, for example BND → AGG. The advisor or tax preparer confirms it, and Claude never calls a pairing safe. Where the holdings source reports dividend or capital-gain reinvestment, Claude checks it on positions to be sold at a loss, since an automatic reinvestment inside the 30-day window can make the sale a wash sale. Losses reported as already disallowed are mentioned.